**Q: The file paths in my `v3/change.patch` all point somewhere inside `.claude/hillclimb/`. Cosmetic, or a real problem?**

It needs fixing. In an eval hill-climbing loop on a Claude app (change, re-score, repeat), `vN/change.patch` should be cut against your real source paths. A patch made from a scratch copy under `.claude/hillclimb/` describes edits to that copy, whereas every hunk should read as an edit you can apply straight to your repo.

Iterating on a temporary copy is fine, but diff the original file when you produce the patch. The same hunks are what the full report viewer renders in its diff drawer, which opens when you click a variant row in Summary, so correct paths carry through to the report.